The new Inspector family consists of three Inspector V2 tools for the Model Context Protocol (MCP): the browser-based Web Inspector, the CLI Inspector for the command line, and the TUI Inspector, a terminal UI. All three share Inspector Core, a common layer of MCP and protocol interfaces. The Inspector V2 Working Group charter targets the end of Q2 for publishing the family and making it generally available.